The owner of a mid-sized farm-equipment dealership in Canada has heard that a telecom company built an AI system for its own employees, and he asks whether an outside business like his could use it.

The system is Fuel iX, the proprietary generative AI platform built by TELUS. According to Anthropic's customer story, Fuel iX succeeded so well internally that TELUS made it available to customers too. TELUS offers it to businesses of all sizes, so a smaller company is within the intended audience. The story describes Fuel iX as a safe, secure and flexible solution that gives access to models such as Claude, and it presents the offer as part of TELUS's effort to drive AI adoption across Canada.